The canva-creator skill in Anthropic's small-business plugin sets an order of work for Claude so that Canva autofill does not produce empty placeholders:

1. Build the calendar.
2. Inventory every autofill field slot by slot.
3. Upload missing product images.
4. Confirm all field values with the business owner.
5. Generate the designs in parallel, with every field pre-populated.

The pattern it rules out is firing all `POST /autofills` calls immediately after the calendar is built.